**Ranking from the bottom up**

Noor, a change manager at a bank, wants to offer coaching to staff who send Claude the fewest chat messages. Her sorted report keeps putting the most active people first.

On the Claude API's List User Activity endpoint (Claude Enterprise plan, `read:analytics` scope), `order` sets the direction, `asc` or `desc`. It defaults to `desc` when `order_by` names a metric, producing a top-N ranking, and to `asc` for the endpoint's sort column, `email_address`. Noor overrides it:

```
GET /v1/organizations/analytics/users?order_by=chat_metrics.message_count&order=asc
```

The direction applies to `order_by`, or to the default sort field when `order_by` is omitted. Sorting does not mix with grouping: a request that has `group_by[]` returns 400 if it also sends `order_by`, or `order` without `order_by`.